The only infrastructure person at a game studio has one spare host and an afternoon. He wants proof that Claude Code cloud sessions can run on studio hardware before he plans a fleet.

The smallest working Claude Code self-hosted environment (public beta, Team and Enterprise plans) is one runner on a single host, running one test session. A runner is the process that executes sessions. He will move between two places. On claude.ai he creates the environment, checks its status and routes a session to it. In a terminal on the host he does everything that concerns the runner.

This trial isn't ready for the studio's game code. Before connecting real repositories or internal systems, he should work through production hardening, which covers security posture, egress control, git credentials and orchestration.